**The JSON on the Claude Code page of the Enterprise Admin Console**

The JSON on the Enterprise Admin Console's **Claude Code** page has the same format as `managed-settings.json`, but Claude Code applies only a fixed list of its settings. Every setting off that list is ignored. Examples include `permissions.allow`, `permissions.defaultMode`, `model`, `forceLoginOrgUUID`, `requiredMinimumVersion`, and `cleanupPeriodDays`. A switch that loosens a limit is ignored as well, so this JSON changes nothing:

```json
{ "disableWorkflows": false }
```